Elena writes release notes for a game studio using a Claude Code skill. Its `SKILL.md` contains only instructions, with nowhere to slot in extra text. One day she types a version number after the skill name and wonders whether Claude ever saw it.

It did. When a skill is invoked with arguments and no placeholder in its content receives one, Claude Code appends `ARGUMENTS: <your input>` to the end of the skill content. Her version number arrived on that final line.

A placeholder is any of three things: `$ARGUMENTS`, an indexed form such as `$1`, or a named argument. If Elena wants the value in the middle of a sentence, she can write `$ARGUMENTS` at that spot, and it is replaced with whatever follows the skill name.